The disambiguation rule in the pre-meeting skill of Claude for Financial Advisors tells Claude to query the CRM (for example Salesforce, Redtail or Wealthbox) by name and confirm identity before pulling anything. When several contacts match, the advisor sees each candidate's name, masked email and account and says which household is theirs. A clearly better match, such as an exact email match or the most recent activity, is pre-selected as the default, though the advisor still has to confirm it. Claude is never to proceed on a name match alone, because common names return coincidental matches and pulling the wrong client's data is a privacy incident.